`audience, userProject, authFlow, oidc`, named in Claude Code's message `one of these is missing, too long, or can't be used`, points to the in-app Workforce Identity fields on the Enterprise Admin Console **Connection** page. The admin fills in **Workforce Identity audience** in this form:

```
//iam.googleapis.com/locations/global/workforcePools/POOL/providers/PROVIDER
```

In **Workforce Identity IdP (OIDC)**, the admin fills in **Client ID**, plus either **Issuer URL** or both **Authorization URL** and **Token URL**, each starting with `https://`. A filled-in **Workforce Identity billing project** must be a Google Cloud project ID or project number.